Saving up included API credits across periods isn't possible on Claude Max, Ultra, or Team plans, since any leftover amount lapses when the billing cycle closes and is not carried forward. A fresh credit follows soon after the next plan payment goes through. For subscribers on annual plans, both the delivery and the expiry of these Claude API credits happen on a monthly schedule.